**I'm new to this and reading about the Spacefast plugin for Claude. Apart from the domain, team and tag stuff, what other tools does it come with? Is there something for stopping a build?**

There is: `cancelBuild` appears in the Spacefast plugin's tool list in the Claude marketplace. Six other listed tools refer to Spaces, Spacefast's name for what a team publishes and manages. They are `choose_space`, `archiveSpace`, `addSpaceLabel`, `applySpaceRuntimeChanges`, `analyzeSpaceSourceConnection` and `acknowledgeSpaceContentSync`. The list also has `askDocs`. One spelling detail is worth noticing: `choose_space` is written in lowercase with an underscore, while the other seven names here run their words together with capital letters.